# Why a Uniform CRUD Wrapper Breaks on the Managed Agents SDKs

Teams that wrap an SDK in an internal library often define one interface for every resource: create, read, stream, archive, delete. Claude Managed Agents (beta) has enough exceptions that such an interface needs a per-resource mapping rather than a single template.

Creation is the first place the template slips. Most resources use `create` in Python and TypeScript (`New` in Go), yet a session resource, meaning a resource attached to a session, is attached with `client.beta.sessions.resources.add`. Go spells it `client.Beta.Sessions.Resources.Add`. A wrapper that generates `sessions.resources.create` names a method that isn't there.

Streaming slips across languages. Python and TypeScript call `sessions.events.stream`, and capitalizing that into `Stream` for Go produces the wrong name. The Go method is `StreamEvents`, both in `client.Beta.Sessions.Events.StreamEvents` and in `client.Beta.Sessions.Threads.Events.StreamEvents`.

Removal varies the most, so the wrapper should record what each resource supports. Five resources accept both `delete` and `archive`: Environments, Sessions, Vaults, Credentials and Memory Stores. Four accept `delete` and nothing else: Session Resources, Files, Skills and Memories. A generic `archive()` on any of those four has nothing to call.

The memory family shows three patterns at once. A Memory Store can be deleted or archived, a Memory inside it can only be deleted, and a Memory Version allows neither. For versions the SDKs offer `redact` instead: `memory_stores.memory_versions.redact` in Python and TypeScript, `MemoryStores.MemoryVersions.Redact` in Go.